**Practice problems: context management for long-running Claude API agents**

Each problem is solved with context editing, compaction, memory, or a mix of them.

**Problem 1.** A data-cleaning agent has made hundreds of tool calls. Its transcript is full of query results and finished thinking that it no longer needs, and no summary of them is wanted.

*Answer:* Context editing. It clears tool results and thinking blocks according to thresholds the developer configures, keeping the transcript lean without summarizing.

**Problem 2.** A planning conversation is on course to exceed the context window limit.

*Answer:* Compaction. Earlier context is summarized on the server side into a compaction block. The harness's handling of `response.content` is critical once compaction is in use, so that code deserves the closest review.

**Problem 3.** An agent's process is restarted every night, and each morning it must know which datasets are already done.

*Answer:* Memory. Claude writes its progress to files in a memory directory and reads them back later. Neither of the other two patterns helps here, since both operate only inside a session.

**Problem 4.** One agent shows all three symptoms above. Which single pattern should the developer pick?

*Answer:* The question assumes a choice that isn't required. The patterns work together, and many long-running agents run all three: editing prunes stale turns, compaction summarizes as the limit approaches, and memory persists state between sessions.

**Problem 5.** A colleague enables compaction so that tomorrow's new session will start from today's summary. Is that sound?

*Answer:* No. Compaction is an in-session mechanism, and anything a future session needs belongs in memory files.